**Code review: "Migrate sandbox scripts off partner key"**

*Context: the pull request updates scripts that run in a Claude Managed Agents (beta) `limited` cloud sandbox, where the Claude API rejects some calls. It changes three things, and each drew a comment.*

**Change 1: the value of `ANTHROPIC_API_KEY` in the sandbox goes from a partner organization's key to our own.**

Please revert this. Our organization runs the session, and substituting its API key or access token for another organization's key is not a valid migration. The agent's tool settings, approvals and budget have no effect on calls that sandbox code makes with that credential. The call itself has to leave the sandbox.

**Change 2: the summarization script keeps calling the Claude API from the sandbox because the agent reads its output mid-session.**

Needing the result during the session is the case custom tools handle. Define a narrow custom tool for summarization, run it in our application, and check the input there before making the API call.

**Change 3: a sandbox script deletes the old vault credential and then saves its replacement.**

This one blocks the merge. A vault or vault credential should never be archived or deleted from the sandbox in order to replace it. Consider the failure order: the delete succeeds, the save fails, and the old credential can't be used again. Calls that save vault credentials belong on a developer's machine, in CI or on our servers, as do all remaining calls that fit neither a custom tool nor multiagent orchestration. Our CI pipeline would suit this script.

**Follow-up:** the repository also starts a self-hosted worker inside the sandbox. That worker needs to run on our own infrastructure.